A `navigate` URL that your own code swaps for another after the configured checks have passed is never shown to the URL policy. That follows from the ordering in the beta browser toolset of Anthropic's Python and TypeScript SDKs. First come the URL policy, the file policy, and `confirm`; only then does the driver code that may change the input get its turn, with no repeat check afterward. That code is the before hook, written above the parent call in an overridden `execute`.

```python
def execute(self, context, name, input):
    # URL policy, file policy, and confirm have already run
    changed = rewrite(input)  # your function
    return super().execute(context, name, changed)
```